To make a spreadsheet or data file available inside every session that a Managed Agents deployment starts, the file is first uploaded through the Files API and then referenced by its ID. Without a custom location it appears in the container at `/mnt/session/uploads/<file_id>`, and setting `mount_path` puts it elsewhere. In the beta Claude API, this is expressed as an entry with `type: "file"` and a `file_id` in the `resources` array of `POST /v1/deployments`.

```json
{
  "type": "file",
  "file_id": "<file_id>",
  "mount_path": "/workspace/input.csv"
}
```